**What `tag_key_not_list` asks you to do instead**

`tag_key_not_list` marks a request that treated an any-value tag key as if its values could be managed. In the Claude Admin API's project tags beta, a key that takes any value doesn't let you list its values or add to them, and either attempt fails with status `400` and this code. To use a value with such a key, set it on a project directly, with no add step beforehand.